Someone deciding whether to write `claude-haiku-4-5` or `claude-haiku-4-5-20251001` in a Claude API integration is choosing between an alias and a pinned snapshot of Claude Haiku 4.5. Understanding that choice means knowing how Claude's model IDs, aliases and pinned snapshots work in general. The Claude Platform documentation treats the subject at https://platform.claude.com/docs/en/about-claude/models/model-ids-and-versions, under the title Model IDs and versioning.